Scott Burns, who leads Montgomery County Food Bank in Texas as President and CEO, made a prediction in Anthropic's customer case study about Claude's future effect on his work. He expected the biggest impact to be the ability to do new and impactful things that he could not have done otherwise. "I'm going to be a much better steward of dollars as a result of this capability," he said.